Teams building an agent can end up tuning it on offline data, reworking it once live data arrives, setting up production late, and spending their subject matter experts' hours on writing test cases. Anthropic's forward deployed engineers say one choice of eval data addresses all of these: instead of having experts hand-select and export old cases, take every case from a given period across each production system that the agent reads. In their playbook from December 7, 2026, this snapshot of production systems is described as the best place to begin an eval set.